**Q: We're about to export our organization's Claude conversation history. Does memory need a separate export?**

It doesn't. In Claude's legacy memory experience, which a small number of Team and Enterprise organizations still use, standard conversation history exports include both the memory synthesis (the key insights Claude compiles across a user's chat history) and the chat summaries. All exported chat summaries remain tied to their source conversations.

All memory is retained and exportable by admins in accordance with your organization's data retention policies. Turning memory off doesn't remove it from data exports, and incognito chats are included in organizational data exports as well.